**Source type `"scim"` on RBAC Groups**

Source type `"scim"` marks an RBAC Group that was provisioned by an identity provider. The membership of such a group cannot be modified via the Claude API. As a result, the beta Remove RBAC Group Member endpoint, `DELETE /v1/organizations/rbac_groups/{rbac_group_id}/members/{user_id}`, cannot remove a User from a `"scim"` group. The endpoint is part of the RBAC Groups API, which is limited to Claude Enterprise organizations.